Step 1 of the credential cleanup, revoking the setup tokens you got for the correct tunnel, is mandatory whenever you correct a Claude Enterprise MCP tunnel domain or ID. Steps 2 and 3 are conditional. Step 2 compares certificate authority (CA) fingerprints, and step 3 revokes credentials on the wrong tunnel. Skip both unless another tunnel is involved, meaning that the install or an added host used its ID or tokens, setup ran for it, or it lists the CA.